MCP connector calls let a Claude Code artifact, a live web page published to claude.ai, fetch data each time someone views it. The page then shows current data rather than a snapshot from the session that built it. Connector calls from artifacts are available on Pro, Max, Ultra, Team, and Enterprise plans and require Claude Code v2.1.209 or later. On earlier versions, Claude publishes the page with whatever data the session gathered while building it.